A ski resort's chat widget gets hundreds of "how cold is it?" conversations a day. The first draft of the backend set up everything from scratch for each visitor, and the developer suspects that much of it could be done once.

In Claude Managed Agents (beta), the agent and the environment are created one time and reused across sessions. Each conversation needs only a new session that refers to them through `agent` and `environment_id`. In Python:

```python
# once
agent = client.beta.agents.create(
    name="weather-agent",
    model="claude-opus-5-6",
    system="You are a concise weather assistant.",
)
environment = client.beta.environments.create(
    name="weather-env",
    config={
        "type": "cloud",
        "networking": {"type": "limited", "allow_package_managers": True},
    },
)

# for each visitor
session = client.beta.sessions.create(
    agent={"type": "agent", "id": agent.id, "version": agent.version},
    environment_id=environment.id,
)
```

This example environment has the type `cloud`, with `limited` networking and `allow_package_managers` set to `True`. The developer moves the first two calls out of the request handler and leaves session creation inside it.